A contractor who had access to a ski-rental site's notification receiver has finished the job, and the owner wants a fresh secret for signed callbacks. Her deploy role can edit the endpoint, yet the request for a new secret is denied.

The endpoint is a webhook, and on Claude Platform on AWS regenerating its signing secret has a dedicated IAM action, `RotateWebhookSecret`. `UpdateWebhook` does not include it. The full set of webhook routes is:

```text
POST   /v1/webhooks                                  CreateWebhook
GET    /v1/webhooks                                  ListWebhooks
GET    /v1/webhooks/{id}                             GetWebhook
POST   /v1/webhooks/{id}                             UpdateWebhook
DELETE /v1/webhooks/{id}                             DeleteWebhook
POST   /v1/webhooks/{id}/regenerate_signing_secret   RotateWebhookSecret
```

She adds `aws-external-anthropic:RotateWebhookSecret` to the role's policy and then calls `POST /v1/webhooks/{id}/regenerate_signing_secret` with the webhook's ID. Because the two actions are separate, she can also give rotation to one role and editing to another.